`skills()` and `artifacts()`, reached from `client.beta().organization().analytics()`, are beta analytics resources in the Anthropic Rust SDK with one `list` method apiece. `skills().list(SkillListParams)` sends `GET /v1/organizations/analytics/skills`, and awaiting it returns `Page<BetaAnalyticsSkillActivity>`. `artifacts().list(ArtifactListParams)` sends `GET /v1/organizations/analytics/artifacts`, and awaiting it returns `Page<BetaAnalyticsArtifactActivity>`.

```rust
// params: ArtifactListParams -> Page<BetaAnalyticsArtifactActivity>
client.beta().organization().analytics().artifacts().list(params).await
```